Wei added a color for mouse-selected text to his Claude Code custom theme, saved the file, and saw nothing change. The value is valid and the token name is spelled correctly, so he suspects a bug.

The cause is the renderer. Claude Code uses three theme tokens only in fullscreen rendering mode, where you scroll inside Claude Code rather than with the terminal's native scrollback:

- `userMessageBackgroundHover`: background behind a message while hovered or expanded
- `selectionBg`: background of text selected with the mouse
- `composerSidebarBackground`: background of the panel beside the conversation, such as the diff panel or a mod's pane

```json
{
  "name": "Full",
  "base": "dark",
  "overrides": {
    "userMessageBackgroundHover": "#312e81",
    "selectionBg": "#475569",
    "composerSidebarBackground": "#0f172a"
  }
}
```

Wei was in the default renderer. Running `/tui fullscreen` switches modes and saves the preference, and these three colors then apply.